A `404` reply from the organization webhooks API (Claude API, beta, `/v1/organizations/webhooks`) has five possible causes. Two concern the organization: Anthropic hasn't turned on organization webhooks for it, or it has HIPAA readiness enabled. Three concern the request: the `anthropic-beta: webhooks-2026-10-07` header is absent, the credential is of a kind these requests don't accept, or the `webhook_endpoint_id` in the path matches none of the organization's endpoints. Only the last of the five is about an endpoint that can't be found.